**`required by your org` in `claude plugin list`**

Claude Code's `claude plugin list` shows this marker on a synced plugin that your organization has marked as required on claude.ai. Such a plugin loads even if you disabled it earlier. `claude plugin disable` refuses to turn it off and prints:

```
Plugin "<name>@synced" is required by your organization and can't be disabled here. Contact your admin to change it.
```